**The Claude Compliance API is read-only, right?**

*I'd filed it under "look, don't touch" when I drew up our integration plan.*

It isn't limited to reading. Security, legal, and compliance teams use the Compliance API for three jobs: auditing activity, feeding events into downstream tooling, and retrieving or deleting content. Deletion belongs in your plan alongside retrieval.

One boundary matters for the content work. The content endpoints, meaning those for chats, files, projects, project attachments, and sessions, serve Claude Enterprise data only, and they require a Compliance Access Key carrying the relevant scope. The Activity Feed of events is broader: Claude Enterprise and Claude Console customers can both use it with a key that has the `read:compliance_activities` scope.